# Code review: moving a service to the Anthropic Python SDK v2

The change under review upgrades `anthropic` to 2.0.0, the first version on Claude API version `2026-10-21`. The service calls the Claude API through a gateway that checks its own token.

```python
client = Anthropic(api_key=key, auth_token=token)
override = {"X-Api-Key": other_key}   # passed as extra_headers on some requests
```

**Line 1, blocking.** This constructor now raises `ValueError`. A v2 client accepts at most one of `api_key`, `auth_token`, `credentials`, `config` and `profile`, where `None` doesn't count. The limit also holds within one `copy()` or `with_options()` call. In v1 the error was `TypeError` and covered only two of the last three options, so this pair was allowed. To give the gateway its token and the API its key, write:

```python
client = Anthropic(auth_token=token, default_headers={"X-Api-Key": key})
```

The gateway must also drop its `Authorization` header before forwarding, as the Claude API expects one credential for each request.

**Line 2, blocking.** On a client that holds an API key, a per-request `X-Api-Key` no longer replaces it, and both keys are sent. For such a client the single-request override is `extra_headers={"Authorization": f"Bearer {other_key}"}`.

**Note on copies.** A credential given to `copy()` or `with_options()` replaces the client's own, whichever kind each one is. The base URL and headers that came from the old credential's config or profile leave with it, and the new credential's take over. A base URL that you passed yourself remains.

**Note on AWS.** Don't count on the `ValueError` to catch this mistake on platform clients, which follow their own rules. `AnthropicAWS` accepts `auth_token` beside `api_key` without an error and sends the key.